**The 15.0k-token limit on agent descriptions in Claude Code**

Claude Code sets a size limit of 15.0k tokens for agent descriptions. Going past that figure triggers a notice that is classed among the configuration warnings, worded `Agent descriptions are over the 15.0k-token limit`. A second message in the same category also concerns description length and contains the text `agent descriptions are too long`.